Giving a Claude Code subagent a smaller auto-compact window than the one set by `CLAUDE_CODE_AUTO_COMPACT_WINDOW` did not work before version 2.1.312, because the subagent's own value had no effect on that window. From 2.1.312 on it takes effect when it is lower. Making the window larger than the variable allows remains impossible this way. The subagent setting involved is `autoCompactWindow`.